**Q: Clearing a Cowork project thread out of Recents is the same as deleting it inside the project, isn't it?**

The two differ in what happens to files. When you delete a thread from anywhere other than its menu in the project, such as **Recents**, the files that Claude saved outside your folders are deleted with it. Claude Desktop tells you so before it deletes them. To keep Claude's files with the project, delete the thread from its menu in the project, which puts them in a folder named after the thread. Threads are part of Cowork projects when your organization deploys Claude Desktop with its own model provider and has turned on the project coordinator.